Code that needs the ID of a memory just deleted through the Claude API should read `memory_id` from the response. The beta Delete a Memory endpoint reports that `mem_...` value in two fields of its `BetaManagedAgentsDeletedMemory` confirmation, but only `memory_id` is current. The other field, `id`, is marked deprecated, with `memory_id` named as its replacement.